Locating a file and bringing it into a governed workspace are covered by five tools available to an AI assistant. Two carry listing names (`list_files` and `list_unenrolled_files`), two carry search names (`search_files` and `search_drive_files`), and one is for enrollment (`enroll_file`). This set comes from Rockhopper MCP, listed in the Claude marketplace, which depends on enrollment because it works on files enrolled in a Rockhopper workspace.